The Claude Code Analytics API and the Rate Limits API serve different administrative needs on Claude Platform. The Claude Code Analytics API monitors developer productivity and the adoption of Claude Code. The Rate Limits API reads the rate limits configured for an organization and for its workspaces, and it can also set rate limits at the workspace level.